**Q: A colleague told me the Claude Enterprise security center only shows who's allowed to use Claude in Word, Excel and the other Microsoft apps. Is it really just an access list?**

No, access is one of four areas. According to Anthropic's December 16, 2026 changelog entry, the Claude for Microsoft 365 controls in the Claude Enterprise security center cover:

- who has access to Claude for Microsoft 365
- whether Claude can work across Office apps
- code execution
- Microsoft Purview sensitivity labels

These controls are for Claude in Excel, Word, PowerPoint, and Outlook. An Enterprise admin can see them by going to Organization settings > Security posture.